**How does policy-starter handle separate matters? I'm in-house, but a colleague at a firm uses matter folders.**

The policy-starter skill in Anthropic's ai-governance-legal plugin checks `## Matter workspaces` in the practice-level CLAUDE.md. If `Enabled` is `✗`, the default for in-house users, it uses practice-level context and the matter machinery stays invisible.

If workspaces are enabled and no matter is active, Claude is told to ask which matter this is for. The user can say `practice-level` or run:

```
/ai-governance-legal:matter-workspace switch <slug>
```

Claude is then to load the active matter's `matter.md` and write outputs to `~/.claude/plugins/config/claude-for-legal/ai-governance-legal/matters/<matter-slug>/`. The skill says never to read another matter's files unless `Cross-matter context` is `on`.